**Q: When was Anthropic's intro webinar for Claude Duet set to run, and who was presenting?**

Anthropic scheduled "Meet Claude Duet: Your Proactive Agent for Work" as a live session on Dec 17, 2026, from 11:00 AM to 12:00 PM PT. The presenters came from the team that built Claude Duet, Anthropic's app for busy professionals in which Claude acts as a proactive agent. Three Anthropic speakers were featured: Karan Ahuja, Head of Product for Claude Duet; Gabe Mulley, Member of Technical Staff; and Nicole Zhang, from Product Marketing. The hour was planned to finish with live Q&A.